An administrator who wants Auto mode, where Claude decides which actions need approval, to know what the organization trusts and to follow extra block and allow rules writes an object in the format of the `autoMode` value from Claude Code's settings. The limit on its length is 16,384 characters. In Claude Desktop on 3P (third-party mode), that object goes in the managed-configuration key `autoModeRules`, which the app has supported since version 6.28899.2.